**The URL for firing a Claude Code scheduled task is on api.anthropic.com, so it's just another Claude Platform API endpoint, correct?**

It isn't, despite the hostname. The `/fire` endpoint, which starts a Claude Code cloud scheduled task (formerly a routine, in research preview), is available only to claude.ai users and falls outside the Claude Platform API surface. Its full reference does appear in the Claude Platform documentation, under "Trigger a routine through the API", which adds to the confusion.

Scheduled tasks are offered on Pro, Max, Ultra, Team and Enterprise plans. To call `/fire`, you add an API trigger to a task on the web at claude.ai/code/routines, generate that task's own bearer token, and send it in the `Authorization: Bearer` header.